# Planning a gradual rollout and a rollback path for Claude Fable 5.2

A cautious team often sends part of its traffic to a new model and keeps the old one ready. For a Python service on the Claude API that moves from Claude Fable 5.1 to Claude Fable 5.2, the toggle itself is a single string:

```python
model = "claude-fable-5-1"  # Before
model = "claude-fable-5-2"  # After
```

The risk lies in conversations that are in progress when the string changes. Adaptive thinking is always on for Claude Fable 5.2, and its reasoning is held in thinking blocks that most other models can't read. A conversation that returns from Claude Fable 5.2 to Claude Fable 5.1 has those blocks dropped, and no error signals it. A rollback can therefore look healthy in error dashboards while the earlier reasoning is gone.

Treat the rollout toggle as a router, and list it beside every other mechanism that changes models partway through a conversation:

* the traffic split between `claude-fable-5-1` and `claude-fable-5-2`
* any router that picks a model per turn
* any fallback that retries a request on another model

For each entry, write down the model that the conversation leaves and the model that it reaches, then check whether that particular switch keeps the reasoning. Only some do.

If other services in the same rollout start from Claude Mythos 5.1 or a Claude Opus model, they don't need a separate manual. The Claude Fable 5.2 and Claude Mythos 5.2 migration guide gives step-by-step instructions from those models and from Claude Fable 5.1, toward either new model.